`settings.guest_policy` belongs to `anthropic_beta_claude_tag_slack_channel`, the resource in the Anthropic Terraform provider for a Slack channel set up for Claude Tag. It sets what Claude does in the channel while a Slack guest is in it. The attribute has three optional nested attributes, `allow`, `channel_only` and `restrict`, and null clears it. Clearing a stored `restrict` can let Claude answer in the channel while a guest is there.